The `wrap-up` skill in anthropics/launch-your-agent tells Claude to update `agent-overview.html`, the overview page of a Claude Managed Agent build, by editing only the slots that changed instead of rewriting the file. Those slots are the status pill, top-bar IDs and stat cells, run-log `<tbody>` rows, eval verdicts, the schedule with next run times, Console links for the key's workspace, and the v1/v2 next directions. Styling lives in the sibling `overview.css`, linked and never inlined. Should the HTML or `my-agent/overview.css` be missing, Claude first copies the CSS with `cp` from the launch-your-agent skill's `references/`, then writes the HTML once.